**Could a fake database host steal our password from self-hosted Claude Managed Agents 0.20.0? We use Docker Compose but also wrote a connection string ourselves.**

Yes, an impostor host can collect the database password unless the connection string guards against it. Every string that uses a password needs one of these:

- `sslmode=verify-full`
- `require_auth=scram-sha-256`, which works only if your database and any pooler support SCRAM authentication

The Compose stack's own connection string needs no change. The one that you wrote does need the check. While you're reviewing it, also look for forms of connection string that stop the 0.20.0 server from starting.